**A bug showed up at one exact commit and I'd like a Claude Managed Agent to start from that snapshot rather than our latest code. What do I pass?**

Use the optional `checkout` field on the `github_repository` resource. It accepts one of two shapes: `{type: "commit", sha: "..."}` for a specific commit, or `{type: "branch", name: "..."}` for a branch. Your case calls for the commit form. Here it is as a Python `resources` entry:

```python
{
    "type": "github_repository",
    "url": "https://github.com/owner/repo",
    "authorization_token": os.environ["GITHUB_TOKEN"],
    "checkout": {"type": "commit", "sha": commit_sha},
}
```

Note the key names: commits use `sha`, branches use `name`. If you omit `checkout` entirely, the session gets the repository's default branch.